**The Claude Code mode that asks before most actions**

A user who wants to be asked before Claude Code makes most file edits, runs most shell commands, or sends most network requests should look for the mode labeled Manual. That label appears in the desktop app, the CLI, and the extensions for JetBrains and VS Code. Its underlying name among the permission modes is `default`, and writing `manual` works too, because Claude Code treats it as an alias.